Before a negotiation, Mei wants to see how her position on one clause has varied across recent vendor deals, each of which is kept as a separate matter. In the privacy-legal plugin of Anthropic's claude-for-legal repository, such a comparison needs two things.

First, the `Cross-matter context:` flag in the practice-level CLAUDE.md must be `on`; it is `off` by default. Second, Mei has to ask explicitly. The matter-workspace skill specifies that with the flag `on`, a skill may read files across matter folders only when the user explicitly asks it to, and it gives this example request: "compare our position on liability caps across the last five vendor matters".

Turning the flag on does not change everyday behavior. Even when it is `on`, the default is to load only the active matter unless Mei asks for a cross-matter view.